**`MessageDisplay` and `displayContent`**

`MessageDisplay` is a Claude Code hook event that runs while assistant message text streams. Its hook can return `displayContent` inside `hookSpecificOutput` to replace the text shown on screen. The change is display-only: the transcript keeps the original text, and so does what Claude sees.

```json
{
  "hookSpecificOutput": {
    "hookEventName": "MessageDisplay",
    "displayContent": "Replacement text for the screen"
  }
}
```